A caterer's developer reasons that two menu-planning agents can't collide over a shared supplier note unless both edit it at the same instant, and that removing a note is always harmless. Both assumptions are wrong.

The notes are memories in a memory store of Claude Managed Agents (beta), and a worker syncs them with each self-hosted sandbox. A conflict exists when a memory changed both in the store and in the sandbox since the previous sync. The window is the whole gap between syncs. The worker syncs after a tool call once the sync interval (15 seconds by default) has passed, so that gap has no fixed length.

A deletion counts as a change. An agent that removes a file while another session's update lands in the store has produced a conflict. For an `access: "read_write"` store, the worker resolves it at the next sync.